Lukas, a university student, is adding live video to a GTK lab-monitoring tool written in C++. He has two puzzles: getting the toolkit to call a method on his object when the window needs painting, and keeping painting from colliding with new pictures arriving.

The `GtkVideoRenderer` example in the Zoom plugin's Video SDK Linux guide, part of Anthropic's knowledge-work-plugins repository, handles both. Its constructor connects to the drawing area's `"draw"` signal with `g_signal_connect`, passing a static callback and `this`. The static function forwards to the member `on_draw`.

```cpp
g_signal_connect(drawing_area_, "draw", G_CALLBACK(on_draw_static), this);

static gboolean on_draw_static(GtkWidget* widget, cairo_t* cr, gpointer user_data) {
    return ((GtkVideoRenderer*)user_data)->on_draw(widget, cr);
}
```

The RGB buffer is shared: the frame callback `onRawDataFrameReceived` replaces it and `on_draw` reads it. A `std::mutex` guards it, and both functions take `std::lock_guard<std::mutex> lock(mutex_);` before touching it.